**Q: We've run internal automation for years, and my first questions are always who can touch what and whether there's a record afterward. How does Claude Managed Agents answer those?**

A: For the record afterward, Claude Managed Agents provides audit trails, which record what each agent did. For access, it integrates with a company's existing access controls. Anthropic also lists a feature of Managed Agents that it calls "trusted governance," which gives agents access to real systems with scoped permissions, identity management and execution tracing built in. Managed Agents is Anthropic's suite of composable APIs for building and deploying production-grade agents at scale, and these features appear in Anthropic's September 28, 2026 post on agent control.